The clock that measures whether an inquiry has gone stale in the claude-for-manufacturing plugin starts when its questions go to the customer. The questions themselves are written on the intake form as sendable email text in `open_questions`; a bullet list of field names is not the form they take. Once the estimator says they have sent them, the form records the moment and the sender. Those two values, mandatory after Gate 1 of the RFQ-to-quote chain is passed, are `questions_sent_at` and `questions_sent_by`.